# Handover conversation: filling in a fact sheet for a Claude Managed Agents integration

Priya is taking over a build agent from Tomás. The agent runs on Claude Managed Agents in cloud sandboxes, the isolated Linux containers that sessions receive from a `type: cloud` environment. They complete a routine fact sheet together.

**Priya:** The first row asks which endpoints the data-handling terms apply to.

**Tomás:** There are three: `/v1/agents`, `/v1/sessions` and `/v1/environments`.

**Priya:** What do the terms say?

**Tomás:** Two programs are listed, zero data retention, or ZDR, and HIPAA. Cloud sandboxes show "Not eligible" under each one.

**Priya:** Should I write the same footnote for both?

**Tomás:** No, because only ZDR has an exception. It is for self-hosted Managed Agents under Legacy ZDR, and self-hosted means sandboxes on your own infrastructure. We use cloud sandboxes, so it does not describe us.

**Priya:** And HIPAA has nothing comparable?

**Tomás:** Nothing. The HIPAA status spans every Managed Agents sub-feature. None of them is eligible, and that includes cloud environments.

**Priya:** The last row is platform support. We call the Claude API today. Do I need separate entries for the other platforms?

**Tomás:** One entry covers them. The Managed Agents API is listed as beta, for all models, on the Claude API, on Claude Platform on AWS and on Claude Models on Google Cloud (Anthropic managed).

Priya's finished rows read:

- **Endpoints covered:** `/v1/agents`, `/v1/sessions`, `/v1/environments`
- **ZDR:** not eligible, except self-hosted Managed Agents under Legacy ZDR
- **HIPAA:** not eligible, all sub-features
- **Platforms:** three, each beta with all models